Does a late pickup by Anthropic turn a last-day answer into a missed deadline? It doesn't in Enterprise Frontier Safeguards (beta). If your team writes its findings on the final permitted day, and Anthropic's scheduled check of `review-responses/` reads them afterward, the response counts. The condition is validity: the response file must meet every format rule, and Anthropic won't tell you if it fails one. The deadline in question is the 7 calendar days allowed for responding to a Safety Case, Anthropic's request that your team investigate a set of messages.